Every day, the analysts at a freight-quoting software company draft queries with Claude while its engineers debug with it. The security lead notices that customers of the company's Claude-powered product have safeguards that these staff prompts lack.

Because the company offers Enterprise Frontier Safeguards (EFS) to its customers, it can get EFS for its internal organization as well. That is the separate organization holding the staff's own use of Claude, and it is covered by the same EFS terms. To begin, an admin of both organizations selects the customer-traffic organization in the Verification Portal and follows the **Enterprise Frontier Safeguards** card under **Programs** to create or link the internal one. The link is permanent.

EFS is in beta. It is available under the company's agreement with Anthropic, such as the Internal use only terms, the Commercial Terms of Service, and the Service Specific Terms.